**Backlog MCP Server: a Claude marketplace plugin for Nulab's Backlog**

Two similarly named things meet in this plugin, and it helps to keep them apart. Backlog is the platform, and it belongs to Nulab. Backlog MCP Server is the plugin, listed in the Claude marketplace at claude.com/marketplace/plugins/backlog, that connects Claude to that platform.

The marketplace listing describes Backlog as covering three kinds of work: project management, issue tracking, and Git/SVN, which is the version-control side of the platform. The listing also says that teams worldwide use Backlog. That statement about its reach is the listing's own description.

Once Claude is connected through Backlog MCP Server, a user can manage five kinds of Backlog content directly from a conversation with Claude:

- projects
- issues
- comments
- wikis
- version-control activity

These line up with the platform's description. Projects belong to project management, issues to issue tracking, and version-control activity to Git/SVN, while comments and wikis complete the list.

The listing also carries a field called the developer tier, and for Backlog MCP Server its value is "Verified". The marketplace defines the label in one sentence: "Verified plugins come from developers whose identity Anthropic has verified." The label is therefore a statement about the developer's identity, and Anthropic is the party that did the verifying. A separate field on the same listing, "Made by", reads "Unknown".